A chief technology officer at a logistics company is looking for a way to have AI agents take on real engineering work across several production systems, while her leadership team still wants oversight of what those agents do. One product she finds on the Claude Marketplace is Factory, categorized there as an autonomous software engineering platform and marked as powered by Claude. Its listing states that "Factory helps enterprises continuously build and operate production software through governed autonomous engineering." Two words in that sentence match her concerns. "Operate" means the claim covers running software as well as writing it, and "governed" refers to the approvals, policies and audit trails the listing says Factory offers. To pursue it, she can use the listing's "Request to buy" option.